**Q: Does clinical-note-extract take a different route for a single note than for a batch?**

No. The clinical-note-extract skill in Anthropic's anthropics/healthcare repository follows the same four steps whether it has one note or many:

```
1  Define schema   — references/01-define-schema.md
2  Extract         — workflows/extract-batch.js (one isolated worker per note)
3  Validate        — span check + run each field's `check`
4  Report          — references/03-review.md
```

First the request becomes a schema of fields. Next, each note goes to its own isolated worker through `workflows/extract-batch.js`. Validation then confirms the spans, which are the quoted passages behind each value, and runs whatever `check` a field defines. The report comes last and is guided by `references/03-review.md`.